**Q: Tapping a Zoom Contact Center rejoin link on Android opens the browser, not my app. Deep-link problem?**

Yes. The Zoom plugin for Claude, a partner-built plugin in the anthropics/knowledge-work-plugins GitHub repository, covers this case in its Contact Center Android troubleshooting guide. The cause it gives is a mismatch in the deep link's host or scheme.

To fix it, the guide says to align the intent filters in the Android manifest with the format of the generated rejoin URL. Take a rejoin URL as it is actually generated, compare its scheme and host with what your manifest's intent filters declare, and change the filters so that both match the URL.